Say your database holds a customer's `ocon_` connection ID or their user profile ID, and you want to end the link. Either ID can be sent to `https://auth.claude.com/v1/oauth/revoke`, as `connection_id` or as `user_profile_id`, one identifier per request. The same URL takes `token` for revocation under RFC 7009. It is the revocation endpoint of Claude Platform OAuth, a beta service whose endpoints and parameters can change.